**`--continue` and `--resume` in Claude Code 2.1.268**

`--continue` and `--resume` are the Claude Code flags for returning to an existing conversation, and version 2.1.268 improved both. The conversation now appears immediately instead of waiting for SessionStart hooks. In addition, the first message sent after returning no longer re-reads the whole transcript.

```bash
claude --continue
claude --resume
```